**What does the request object for a C# streaming call look like?**

*Experienced .NET dev, first time with the Claude API C# SDK. What do I construct and hand to the streaming method? A minimal working request shape would help.*

Build a `MessageCreateParams` and pass it to `client.Messages.CreateStreaming`. This request sets `Model` to `"claude-opus-5-6"`, sets `MaxTokens` to `64000`, and supplies `Messages` as a collection holding one `UserMessageParam` whose `Content` is the prompt:

```csharp
var parameters = new MessageCreateParams
{
    Model = "claude-opus-5-6",
    MaxTokens = 64000,
    Messages = [new UserMessageParam { Content = "Write a haiku" }]
};

Message message = await client.Messages.CreateStreaming(parameters).Aggregate();
```

The last line uses `.Aggregate()` to return the finished `Message`. To process events individually, iterate the stream's `RawMessageStreamEvent` items with `await foreach` in place of that call.